**Why would a date range on the Compliance API local session list come back as 400 Bad Request?**

Check the order of your bounds. The list of sessions on users' machines (`GET /v1/compliance/apps/sessions/local`, Claude Enterprise only) takes `created_at.gte` and `created_at.gt` as lower bounds, and `created_at.lt` and `created_at.lte` as upper bounds. When you send both kinds, the upper bound must be after the lower bound, or the request returns 400. Equal values are allowed only when you pair `created_at.gte` with `created_at.lte`.

Each value must also be an RFC 3339 timestamp, and the UTC offset is required. This pair satisfies both rules:

```text
created_at.gte=2026-07-01T00:00:00Z
created_at.lt=2026-07-08T00:00:00Z
```